**Confirming the chart files before report assembly**

Between 25 and 35 PNG files, plus a file called `chart_index.txt`, should be sitting in a working directory such as `task4_charts/` before Claude moves on with assembling an initiation report. They arrive packed in `[Company]_Charts_[Date].zip`, the output of Task 4, which is marked "Extract this first". Unpacking the archive and then verifying both the image count and the index file is Step 1a of the Task 5 workflow in the initiating-coverage skill, found in Anthropic's anthropics/financial-services repository.